A support lead named Renata is writing a help article for a sales tool that connects to Zoom. Customers ask why the connection keeps working for a long time and then one day wants their approval again.

The oauth skill of the partner-built Zoom plugin in Anthropic's knowledge-work-plugins repository gives a timeline for User OAuth and Device Flow. First the user authorizes, which yields an access token and a refresh token. The access token authenticates API requests, and the refresh token obtains new access tokens without user re-authorization. Each time the 1-hour access token expires, a refresh request returns a new access token and a new refresh token, and this cycle repeats. When the refresh token expires, commonly after about 90 days, the user must re-authorize by restarting the OAuth flow. Renata writes "commonly" in her article, because the skill treats that lifetime as changeable behavior.